Cloud SQL MySQL is a plugin listed in the Claude marketplace, at claude.com/marketplace/plugins/cloud-sql-mysql. Its job is to connect to a Cloud SQL for MySQL database and to interact with that database and the data in it. The listing describes the plugin in a single line: "Connect and interact with a Cloud SQL for MySQL database and data."